Suppose a Claude API application has a chat endpoint, a background worker, a subagent, a retry handler, and a tool that calls a model internally. Each of these sends requests, and each needs its own way to reach a second model when a safety classifier declines one with `stop_reason` set to `refusal`. That resend to a different model is called fallback. The best practice is to go through the request paths one by one and give every path its own fallback.